**When more add-ons make results worse**

Over a few months, Jonas, a freelance developer, installed nearly every Claude Code add-on he came across and kept appending notes to his project instructions. Lately the workflow he expects doesn't start on its own, and his naming rules slip through the cracks.

His setup may be carrying too much. Every feature added to Claude Code consumes some of Claude's context. An excess can fill the context window, and it can also add noise that makes Claude less effective: skills may not trigger correctly, or Claude may lose track of your conventions.

Costs differ by feature, so Jonas can trim selectively. CLAUDE.md content counts on every request, and the rule of thumb is to keep it under 200 lines. Reference material can move to skills, whose full content loads only when used.